Searching BioRender's scientific templates from Claude Code depends on a connection made earlier in Claude, and on both products using one Claude account. If Claude Code is signed in to another account, this command switches it:

```
/login
```

A restart of Claude Code follows the sign-in. The order for getting the BioRender connector into Claude Code is therefore to connect BioRender in Claude, sign in with the matching account, and restart.